**Worked example: following an overspend with Claude and Cube**

Suppose a finance analyst has added Cube Software from the Claude marketplace on claude.com and suspects that one department is spending more than planned. The listing connects Claude to the Cube financial planning platform through the Cube MCP (Model Context Protocol) server. The example below uses only capabilities that the listing describes.

*Finding the gap.* The analyst starts by asking Claude for budget vs. actuals and for opex, meaning operating expenses, by department. Both are among the analyses that the server supports. The others are forecast variance, revenue and margin by product, headcount vs. plan, and cash burn, so the analyst could also check whether the department's headcount has run ahead of plan.

*Finding the cause.* A department total shows that a gap exists but not what produced it. According to the listing, users can drill from any number to the transactions behind it, which it calls tracing to the source. The server's tools include `get_drilldown_data`. The analyst asks Claude to show the transactions under the line that looks too high.

*Testing a response.* To see what a lower spending assumption would do, the analyst asks Claude to duplicate a scenario and tries the assumption in the copy. The listing describes this as testing assumptions without touching the plan of record, and `duplicate_scenario` is one of the server's tools.

Across all three stages, the listing says, the analyst's own Cube permissions are enforced on every request. The sequence follows the purposes that the listing gives for bringing Cube financial context into Claude: analyzing performance, modeling scenarios and moving decisions into action.